`limit` is an optional numeric query parameter of List Plugin Versions (`GET /v1/organizations/plugins/{plugin_id}/versions`) in the Claude Plugins API. It sets how many items are returned per page. The default is `20`, the minimum is `1` and the maximum is `1000`. Like the rest of the Plugins API, the endpoint is available to Claude Enterprise organizations only, and not where HIPAA readiness is enabled.